**I want staff to browse the web in the Claude desktop app's Browser pane, but I don't want Claude reading or clicking on outside sites. Is there a setting for only that?**

There is: the managed setting `browserExternalPageTools`, set to `"disabled"`. It prevents Claude from using its tools to read external pages in the Browser pane or act on them. Your staff can go on opening external sites themselves.

Developers don't lose their previews either. In the Code tab, local dev server previews continue to work with Claude's tools. Cowork and chat in the desktop app are stricter: there, Claude can't use its tools on built-in browser pages, localhost included. The desktop app is what reads this key; the Claude Code terminal CLI ignores it.